The `thinking` parameter of the Claude Messages API turns on extended thinking, a deprecated mode for earlier models such as Claude Haiku 4.5, when it is set to `{"type": "enabled"}` with `budget_tokens`. Two bounds apply to the budget. It must be 1,024 tokens or more, and it must stay below `max_tokens` so the answer has room. These Python SDK arguments to `client.messages.create` satisfy both:

```python
max_tokens=16000,
thinking={"type": "enabled", "budget_tokens": 10000},
```